**What's the canonical JSON form for leaves in Anthropic's Access Transparency log? Does it have a name I can search for?**

Search for the JSON Canonicalization Scheme. It is specified in RFC 8785 (https://www.rfc-editor.org/rfc/rfc8785), and it is the scheme used for the leaves of an organization's Access Transparency transparency log. A leaf is the log entry that an Access Transparency event (`anthropic_access` or `cmek_preserve`) becomes when it is appended.

The scheme is only part of rebuilding a leaf. The first byte of a leaf entry is its leaf version, which says which set of fields the leaf commits to, and one log can hold leaves of more than one version. The log is in beta, so its endpoints and response shapes can change.